The Message Batches API offers Claude Opus 5.5 a higher output ceiling than the synchronous Messages API does. A synchronous request to `claude-opus-5-5` can return at most 128K output tokens. A batch request that carries the beta header `output-300k-2026-03-24` can return up to 300k output tokens. Both conditions are needed for the larger figure: the request goes through the Message Batches API, and it includes that header. The 300k limit is a beta capability.